Claude Tag lists a channel's standing instructions when someone asks for them. A standing instruction is one that is sent once and that Claude keeps acting on, such as trying to reproduce every new bug report posted in the channel. With the list in view, a user can change an instruction or stop it.